On a whiteboard at a solar-panel installer, three wishes are listed for the quoting agent: pass permit questions to a specialist, reprice hundreds of old quotes in the background, and get a sanity check on an unusual roof layout.

Each wish matches one of the three approaches that multiagent orchestration (beta) offers in Claude Managed Agents:

- **Subagents:** the agent delegates the permit task and reads the subagent's report.
- **Dynamic workflows:** the agent writes a program that runs many agents in the background and combines their results, which fits the repricing.
- **Advisor:** the agent consults an advisor model about the roof.

The first two move work to other agents. The third does not: the agent receives guidance and still produces the layout itself. The `multiagent_20261001` type allows all three together. Amazon Bedrock offers neither that type nor advisor models.